**Q: Is it fair to say LaunchNotes wants Graph to catch trouble early, before it blows up?**

Yes, that is the goal as LaunchNotes CEO Tyler Davis stated it. In Anthropic's case study he said: "Our goal is to help engineering managers anticipate and prevent problems before they escalate." He also made a claim about the time involved: "Graph transforms hours of manual analysis into instant insights." Graph is LaunchNotes' developer productivity product for engineering teams. It is built on Claude in Amazon Bedrock and combines Claude's analysis with data from GitHub, Jira, and Linear.